A small travel startup wants its trip planner to look up current festival dates online while it answers questions. The founder expects roughly 20,000 lookups a month and asks what that line of the budget will be.

The web search tool on the Claude API handles the lookups, and its price has two parts. The first is a usage fee of $10 USD per 1,000 searches. The second is the standard token cost of the content that the searches generate, charged at the rates of the Claude model in use.

At 20,000 searches, the usage fee comes to $200 USD for the month. That figure does not include tokens, because web search is charged in addition to token usage. The founder's estimate therefore needs two rows: one for the number of searches and one for tokens.